Four strings are valid as allowed callers of the memory tool in a Claude Messages API request: `"direct"`, plus the code execution versions `"code_execution_20250825"`, `"code_execution_20260120"` and `"code_execution_20260521"`. They go in the optional `allowed_callers` array of the `memory_20250818` entry. That same entry can optionally carry `strict`, `input_examples`, `defer_loading` and `cache_control`.

```json
{
  "type": "memory_20250818",
  "name": "memory",
  "allowed_callers": ["direct", "code_execution_20260521"]
}
```